# The candidate's side of micro1's AI interviews

Traditional technical hiring filters applicants with resumes, screening calls and take-home tests. Anthropic's case study of micro1, a recruiting company that builds its interviews on Claude, finds fault with each of them. A resume is not enough on its own to determine whether someone should be interviewed. Screening calls made by hand consume countless recruiter hours. Take-home tests offer little real insight into ability, since up to 85% of candidates use AI to complete the exercises.

micro1's alternative is an interview conducted by AI. As the case study describes it, the platform uses Claude to evaluate technical skills through a dynamic conversation. The assessments are described as consistent and unbiased and the experience as anxiety-free. Evaluation is available 24/7 across time zones. Claude is also used to generate comprehensive interview reports.

The company ties this approach to a view about who gets overlooked. William Almeida, CRO at micro1, said that micro1 wants "to give everyone a voice." His reasoning was that many talented people can't sell themselves properly, so micro1's interviews give candidates the opportunity to define the areas they excel at.